An enterprise architect at an insurer has two meetings coming. A steering committee wants to know in what order to tackle a folder full of aging applications over several years, and a vice president wants solid facts about one claims system before discussing its budget. The `modernize-assess` command in the code-modernization plugin for Claude Code has a mode for each audience.

Portfolio mode, selected with `--portfolio <parent-dir>`, sweeps every immediate subdirectory of the given directory and produces a heat-map that a steering committee can use to sequence a multi-year program. Single-system mode, selected by naming the system, assesses that one system so that a VP of Engineering could take a fact-grounded brief into a budget meeting.

```
/code-modernization:modernize-assess --portfolio <parent-dir>
/code-modernization:modernize-assess claims
```